**StockPilot outputs that are not code bugs**

The StockPilot workshop (Code with Claude 2026) produces four outputs that look worrying but are not code bugs. `infra: ... (retried N×)` in eval output signals transient API overload, and that task should be re-run. A `?` in the tokens column means usage capture raced, and the result is still valid. PASS-SLOW on eval task F3 is baseline behavior: the agent got it right but went over the token budget. A `preview unavailable` note on deploy means a research-preview feature isn't enabled for the key; it is harmless, and the deploy still succeeded.